The `user` turn is a place where an application can give Claude follow-up instructions once a tool has run. On the Claude API, the instructions go after the `tool_result` block, which is the block holding the tool's output, and not inside it. Order matters, because `tool_result` blocks must come before any text in a user message. One exception applies when a server tool is still waiting to run and the previous `stop_reason` was `tool_use`: send only the `tool_result` blocks in that message.